**Q: Should I pre-create a bucket and KMS key for Claude's EFS storage on Google Cloud, then point the setup at them?**

No. The Terraform setup file for Enterprise Frontier Safeguards (EFS, in beta) customer-owned storage creates them itself, which is why you supply a new bucket name. Applying `customer-bucket-setup-gcs.tf`, downloaded from the Claude Console, produces:

- the bucket
- a Cloud KMS key at the `HSM` protection level, which encrypts the bucket
- custom roles
- grants to Anthropic's accounts

The file also readies the bucket to hold Transcripts and Safety Cases. Those files aren't sealed, so anyone with the Viewer role on the project can download and read them. Your organization's policies must permit these resources; for example, `constraints/cloudkms.allowedProtectionLevels` has to allow `HSM`.